Before a recommendation relies on a parameter, a header, a limit, a price or the availability of a Claude API feature, that fact needs checking against a page fetched in the same session, because such facts can change. Memory is not an acceptable origin for them, and neither is the latency guide itself, which yields to a fetched page in any conflict. `/claude-api latency-optimize` in the claude-api skill works this way, and each of its latency levers names a row in the skill's live-sources list.